Dynamic workflows in Claude Managed Agents (beta) let an agent start a workflow run, which spreads work with many pieces over threads (context-isolated agent event streams). Four limits apply: 64 threads working at once in a run today, 1,000 threads over a run's life, a default lifetime of 24 hours, and 10 open runs per session by default. The server sets all four and client code can't configure them. The 64 isn't promised by the API, and the 1,000 isn't a hard ceiling. The agent itself can give a run a shorter lifetime.